**Q: One of my custom tools threw an exception and my whole Claude Managed Agents client quit. I copied the short TypeScript streaming example. Is that expected?**

Yes. The simple streaming loop for custom tools stops on a tool error, and it also stops when a send to the session fails. Anthropic's reference custom tool loop in TypeScript (`client.beta.sessions`, `@anthropic-ai/sdk` 1.19.0 or later) is built to survive both. It catches the tool's exception and reports it as the text of the `user.custom_tool_result`:

```typescript
try {
  text = await callTool(call.name, call.input, signal);
} catch (error) {
  text = `Tool failed: ${error}`;
  isError = true;
}
```

Here `callTool` is the function you write to run a tool. The reference loop also retries failed sends, waiting 10 seconds between attempts, and it answers calls side by side instead of one after another.